Three request elements are rejected with a 400 error for some organizations on the Claude Messages API: a `tools` entry of type `wait_20261101`, a `tool_result` block marked `status: "running"`, and a second `tool_result` sent later for a call that was already answered. All three belong to async tools, the feature with which Claude keeps working during a slow custom tool call. The organizations affected are those that have HIPAA readiness enabled, because async tools aren't available to them.